Amara is the only people-operations coordinator at a growing design studio. Staff post questions such as "what's the onboarding process?" in the policies channel and wait until she's out of meetings. The studio's internal support channel has the same backlog.

Both channels suit untagged replies in Claude Tag, where Claude responds to a message without anyone @-mentioning it. In a reference or policy channel, Claude can answer the onboarding question because it reads the policy doc. In a support or feedback channel, it answers incoming questions because it reads the channel's knowledge base. Nobody has to wait for a person to tag Claude, and whoever asked gets an answer immediately.

Amara turns on automatic replies in each channel and tells Claude there which messages to pick up. With automatic replies on, Claude weighs every message and decides whether to jump in.